# Decision guide: list your MCP server in Claude's directory, or distribute it by URL?

Developers with an MCP server for Claude have three options. A directory connector is listed in Anthropic's directory after Anthropic reviews it. A custom connector skips Anthropic review and is added by a user or an organization Owner who enters its URL. Offering both at once is also possible.

**Do you want Claude to recommend the connector during a chat?** Choose the directory. Suggested Connectors is the feature through which Claude proposes a connector in-chat when it is relevant to the user's task. Each directory entry qualifies automatically, with no separate opt-in, and a custom connector is never suggested.

**Does your server depend on file transfers?** Choose the directory and check the file transfer requirements. Where file transfers are available, they work only for a listing that meets those requirements, so being listed is not enough by itself. Custom connectors don't get them.

**Does your MCP App rely on entry points?** Either route can work, under different conditions. Where entry points are available, a directory connector can use them only under a listing that carries the Verified label. A custom connector uses them without any listing.

**Do you want a permanent page to point people to?** A published directory connector gets a listing URL built from its slug:

```text
https://claude.ai/directory/connectors/SLUG
```

The Dovetail listing at `https://claude.ai/directory/connectors/dovetail`, for instance, shows that connector's description and screenshots. Your slug arrives when your submission is approved and cannot be changed later.

**Is the directory not part of your plan?** Distribute the server as a custom connector, and accept that Claude won't suggest it or transfer files for it.